Quick first answers matter to a tenant-helpdesk bot at a student housing company, but the developer is happy for backup answers to come at normal pace. The request currently sets `fallbacks: "default"`, and he can't find anywhere to say so.

There is no such place. In server-side fallback, where the Claude API retries a refused request on another model, speed is controlled per entry, and with `fallbacks: "default"` no entry can set `speed`. Attempts then follow the request: they run fast when it has `speed: "fast"` and you have fast mode on that model with room under its rate limit, and standard otherwise.

To take control, name the fallback models yourself. A `speed` on a named entry overrides what the attempt would take from the request. This entry runs at standard speed even on a fast mode request:

```json
{"model": "claude-opus-4-8", "speed": "standard"}
```